**Where `disableWslSessions` is read**

`disableWslSessions` is a boolean Claude Desktop key that blocks WSL (Windows Subsystem for Linux) sessions. The notes for v4.23118.0 (2026-11-05) stated that the app reads it from an MDM (device management) profile only. Three other channels are ignored for this key: a local configuration file, a bootstrap server and the Admin Console. Although the key has a JSON form, `workspace.disableWslSessions`, a value delivered through any of those three channels changes nothing.